Three standard tricks sit on the to-do list for a library's book-recommendation kiosk, which calls the Claude API: reuse the repeated part of each request, show the reply as it arrives, and cap how much comes back. The developer plans to ship all three untested, since everyone recommends them.

These are caching, streaming and limits, and the `/claude-api latency-optimize` workflow grants none of them an exemption from testing. Every workload differs, so a good result in another application says nothing certain about this kiosk. Each of the three counts as a win only after the project's eval (its check on answer quality) shows that recommendations held up and a measurement shows that the wait fell, both on the kiosk's own requests. Until then each is a proposal, and if the kiosk has no eval, its timings are labeled "quality not checked".